A freelancer clones an agent workshop, opens the folder and wants to know which file gets written, how the work is verified, and where a finished version lives for comparison.

In the `ship-your-first-managed-agent` directory of Anthropic's cwc-workshops repository, `agent.py` holds the stubs that Claude Code fills in. `check.py` is a headless check of each part against the live API, and each check takes one to three minutes because it runs the real agent. The reference implementation is `solutions/agent.py`.

`CLAUDE.md` contains the instructions Claude Code reads, and `AGENTS.md` has the same instructions for other coding agents. The `skills/` directory contains `incident-triage-runbook` and `postmortem-report`, the instruction folders that the workshop's agents load on demand.